# Decision guide: optional settings for a Message Batch request

Every request in a batch sent to `POST /v1/messages/batches` has a `params` object of Messages API parameters. The settings below are all optional, so start from the need.

**You want to choose where inference runs.** Set `inference_geo`, a string that specifies the geographic region for inference processing. Leave it out and the workspace's `default_inference_geo` is used.

**You want to control which capacity serves the request.** Set `service_tier`. It accepts `"auto"` or `"standard_only"` and determines whether the request uses priority capacity, if available, or standard capacity.

**You want a higher output rate.** Set `speed`, whose values are `"standard"` and `"fast"`. The `"fast"` mode enables high output-tokens-per-second inference. Check the model first, because some models require the `fast-mode-2026-02-01` beta header when `speed` is `"fast"`.

**You want to configure the output itself.** Use `output_config`, which holds options for the model's output, such as the output format.

**You want to reuse a container across requests.** Pass its identifier in `container`.

**You want to describe the request.** Use `metadata`, an object that describes metadata about the request.

The pair most easily confused is `service_tier` and `speed`. The first selects the kind of capacity, and the second selects the inference speed mode. This request sets both, with `MODEL_ID` as a placeholder for the model name:

```json
{
  "custom_id": "summary-7",
  "params": {
    "model": "MODEL_ID",
    "max_tokens": 512,
    "service_tier": "standard_only",
    "speed": "standard",
    "messages": [{"role": "user", "content": "Hello, Claude"}]
  }
}
```